**A caterer's headcount function behind two assistants**

A wedding caterer keeps guest counts in its own database and has a function that returns the number for a given event. Two assistants need it: a quoting chat built on the Messages API and a planning agent built on Claude Managed Agents. The developer hoped to write the plumbing once, but Claude Platform wires a developer's own tool differently in each product.

For the quoting chat, the tool definition goes in the `tools` parameter of the request, and the application returns the headcount in a `tool_result` block.

For the planning agent, the tool is declared on the agent itself with `type` set to `"custom"`. Each time Claude calls it, an `agent.custom_tool_use` event arrives, so that event is what the application has to watch for. The headcount function can stay shared behind the two entry points.